A bank's platform team keeps an approved-features spreadsheet with a row for each capability and a column for each cloud. A group building a fraud-pattern explainer asks whether handling of declined Claude requests can be marked stable on AWS and Google Cloud alike.

On Claude Platform the feature is called refusals and fallback. A refusal is a response declined by a safety classifier, and fallback sends the same request to another model. It is listed as stable on:

- Claude API
- Amazon Bedrock
- Amazon Bedrock (bedrock-runtime)
- Claude Platform on AWS
- Claude Models on Google Cloud (Anthropic managed)
- Claude Models on Google Cloud (Google managed)
- Microsoft Foundry

The spreadsheet needs one qualification. Two of the retry approaches, server-side fallback and client-side fallback, are in beta, so they deserve rows of their own. The third approach is a retry that the group writes itself.